A task like "Send PSR to Todd re: Phoenix blockers" holds three terms Claude would ask about: what PSR stands for, who Todd is (full name and role), and whether Phoenix is a project codename and what it is about. Terms decoded once are not asked about again in later tasks. This interactive decoding of nicknames, acronyms, abbreviations, project references, codenames and jargon is how the `start` skill in Anthropic's productivity plugin processes a task list when bootstrapping memory.